A developer at a community forum company learns that the organization can now retrieve its safety cases from Claude Platform. She reuses the admin key the team made long ago, and the request fails with 403 Forbidden even though that key works elsewhere.

The key's creation time is the cause. On the Safety Cases API, a Console Admin API key (`sk-ant-admin01-...`) has to be created while that API is available to the organization, and an earlier key gets a 403 error. She should create a new Console Admin API key now that the API is available and send the Safety Cases request with it.

That fix is specific to requests for Safety Cases. A 403 on a flagged message read can have other causes and other messages, so her error handler should not assume that a fresh key resolves those as well.